**Is a plain string enough for mid-session system text?**

*Managed Agents, `system.message` event. Do I put my text straight into `content`, or is it wrapped? Any size rule on it?*

It's wrapped. In Claude Managed Agents the event has `type` set to `system.message`, and `content` is an array of text items, each with its own `type` and `text`:

```json
{
  "type": "system.message",
  "content": [
    {"type": "text", "text": "Keep answers under three paragraphs."},
    {"type": "text", "text": "The user prefers metric units."}
  ]
}
```

The array accepts from 1 to 1000 text items, so an empty list is outside the range and so is item 1001. The event appends system-level context to the session for the current turn and all later ones, provided the agent's primary model supports `system.message`.